**Q: Checking before I write this: the plain `POST /files` call in Drive only creates metadata, and the bytes have to go somewhere else?**

Correct. The Google Drive API v3 reference in the google-drive-api skill (claude-tag-plugins repository) lists `POST /files` as a metadata-only create. Its body is a File resource with `name`, `mimeType`, `parents[]`, `description`, `properties{}` and `appProperties{}`. To include content, send the request to the `/upload` host, whose path is `/upload/drive/v3/`.

Updates are split the same way. `PATCH /files/{fileId}` changes metadata: the body holds the File resource fields to change, and the params are `addParents`, `removeParents` and `supportsAllDrives`. Updating the file's content again requires the `/upload` host.